Code review at Deepgram runs through Claude, guided by rubrics that encode where each project sits in its lifecycle. Claude is explicitly instructed not to block on nits, meaning minor points, while staying alert to security issues. Deepgram also runs Claude in its Slack, where it provides ambient briefings and standup recall, as described in Anthropic's case study of the company.